**Q: We run our Zoom Video SDK app in a Linux Docker container with no sound hardware. How do we give it a speaker and microphone through PulseAudio?**

For Docker or headless environments, the Zoom plugin's PulseAudio guide (anthropics/knowledge-work-plugins) installs PulseAudio, loads a null sink named `virtual_speaker` and a null source named `virtual_mic` as virtual devices, and writes the Zoom config file:

```bash
# Install PulseAudio
apt-get update && apt-get install -y pulseaudio

# Create virtual devices
pactl load-module module-null-sink sink_name=virtual_speaker
pactl load-module module-null-source source_name=virtual_mic

# Configure Zoom
mkdir -p ~/.config
echo "[General]" > ~/.config/zoomus.conf
echo "system.audio.type=default" >> ~/.config/zoomus.conf
```

The same guide adds that using the SDK's own virtual audio speaker and mic is the better approach in these environments.